Lesson materials that a teacher can open and edit as Word files, with neither an artifact nor a Claude Doc created, come from one particular route in Anthropic's lesson-planning skill for K-12 teachers. That route is called the "Word path". It belongs to `k12-lesson-plan-creation`, the skill that builds classroom-ready, standards-aligned lesson plans, and its instructions live in `rendering/docx.md` in the anthropics/k12-teacher-skills repository on GitHub.